Workload authorization grants on a self-hosted Claude Managed Agents server have three prerequisites: the agent identity settings, entries in `mcp.allowed_hostnames`, and a list of OAuth authorization servers that can be asked for an agent's access token. If that list is absent, new vault credentials of type `wag` are turned away, and calls relying on one already stored stop working. The list can be written only in the YAML settings file, under the key `agent_identity.wag.authorization_servers`.